**What a tool function is**

A tool function for Claude is a plain Python function. It gets executed automatically when Claude determines that it needs extra information to complete a task. Suppose a user of an application running Claude on Google Cloud's Vertex AI asks "What time is it?". Claude would call the application's date/time tool to get the current time. The trigger for running the function is Claude's decision that more information is needed.